The `memory/` directory is the deep-memory tier of the memory-management skill in Anthropic's productivity plugin (repository anthropics/knowledge-work-plugins). It contains one file and three subdirectories: `glossary.md`, the full "decoder ring" for workplace shorthand; `people/` for complete profiles; `projects/` for project details; and `context/` for company, teams and tools. The skill lays it out like this:

```
memory/
  glossary.md      ← Full decoder ring (everything)
  people/          ← Complete profiles
  projects/        ← Project details
  context/         ← Company, teams, tools
```